When a sales briefing built with the S&P Global plugin runs short of space, the cuts start at the bottom of its list of parts and move upward. This works because the list is ranked by priority, so the four entries at the top are the last to be lost. In order, those four are Company Header, Company Overview, Strategic Priorities & Management Commentary, and Financial Snapshot. Both the ranking and the cutting rule belong to the plugin's Sales / Business Development tear sheet.